**Q: Where do agent teams break down?**

Anthropic's April 2026 article on multi-agent coordination patterns describes agent teams as long-lived worker agents, called teammates, that work autonomously under a coordinator, and it calls independence of subtasks the critical requirement. In the orchestrator-subagent pattern, a lead agent can mediate between subagents and route information, but teammates can't easily share intermediate findings. If one teammate's work affects another's, neither is aware, and their outputs may conflict. Completion detection is also harder. Teammates work for variable durations, so the coordinator must handle partial completion, as when one finishes in two minutes and another takes twenty.